Modeling, formatting and presentation work at analyst grade are the tasks that, by Anthropic's account, teams at leading financial firms are compressing with Claude. Anthropic shows how those teams do it in an on-demand webinar whose featured speakers come from RBC Capital Markets and D.E. Shaw. Its title names the two products involved: "How to transform work with Claude for Excel and Claude for PowerPoint."